Why does the second session of the openshell-policy demo (anthropics/claude-quickstarts) reach example.com without proposing a network rule? The first session was granted that access and used it, so the grant was printed as a diff of the profile's `policy.yaml`, and the script applied it in place of a human reader. The command that produces this diff is `agentpolicy promote`. The opposite job, listing starting grants that would be dropped because they went unused, needs enough evidence for its time window, since absent records do not show disuse. Lacking that evidence, `agentpolicy shrink` declines to answer.